Devon, a data engineer at a retailer, is asked to build an internal chart that shows, person by person, how much Claude use is conversation and how much is delegated work, and whether the balance is moving from month to month. An organization-wide chart is too coarse for that.

The Claude Enterprise Analytics API supplies the data. It reports each member's activity in unified Claude, the experience that combines chat and Claude Cowork, in two parts. One part is chat. The other is sessions, which cover both the cloud sessions where agentic work runs and the Cowork desktop app. Agentic work means Claude running code or working with files and returning finished work. Because activity is available for each member by day, Devon can plot the split and see how it shifts over time. Only the organization's Primary Owner can turn on the Analytics API and create the key, so Devon asks that person first.